**A repeated `errored` result with the same `reason`**

In the Plugins API, `errored` is the `content_scan` status of a plugin version whose content scan ended in an error, and `reason` says why. If you get a new scan of the same files and it ends `errored` with the same `reason` as before, do not upload those files again. Contact support at that point.